`inferenceGatewayBaseUrl`, the full URL of the inference gateway endpoint in Claude Desktop on 3P, is origin-pinned. A URL that a bootstrap server delivers for this key must share the origin of `bootstrapUrl`, or Claude Desktop drops it. Setting `bootstrapOidc` lifts the limit. The limit never applies to a value set in an MDM profile, the local configuration file or the Enterprise Admin Console.